The configuration file for a beekeeping supplier's order assistant has a line reading `region: us-west`, copied from the company's hosting setup. The developer wants the assistant's model calls served from the United States and wonders where that value goes in Claude Managed Agents.

The matching setting is `inference_geo`, which pins the geography that serves an agent's model requests. It accepts two values, `"us"` and `"global"`, so the hosting-style name has to become `"us"`. The field sits inside the `model` object of the agent, the saved configuration created with `POST /v1/agents`:

```json
{
  "name": "Order assistant",
  "model": {"id": "claude-opus-5-6", "inference_geo": "us"}
}
```

Two conditions apply. Setting `inference_geo` on a model that doesn't support geographic inference pinning returns a 400. The chosen value must also be permitted by the workspace's `allowed_inference_geos`, which is checked when the agent is saved.